# CLAUDE.md: Persistent Context for Claude Code

An AI coding agent can only work well in a codebase if it understands the architecture, conventions and workflows of that codebase. Anthropic took up this problem in "Using CLAUDE.md files: Customizing Claude Code for your codebase," a practical guide published on November 25, 2025. The guide covers how to structure the file, best practices, and tips for getting the most out of Claude Code.

The guide begins with repetition. Developers end up explaining the same architectural decisions, testing requirements and code style preferences at the start of every conversation. The burden compounds as a codebase grows, since complex module relationships, domain-specific patterns and team conventions do not surface easily.

CLAUDE.md is the guide's answer. It is a special configuration file that holds project-specific context, such as the project's structure, its coding standards and its preferred workflows. The context is persistent because the file becomes part of Claude's system prompt. Each conversation therefore opens with the information already loaded, and basic facts about the project do not have to be explained again.

The location of the file determines how widely it applies. Placed in the root of a repository, CLAUDE.md is shared with the team. Parent directories are the place for it in monorepo setups. A file kept in the user's home folder applies universally, across all of that user's projects.